"Which call comes first?" asks a developer building a hive-inspection helper for beekeepers. He has instructions and a tool list ready, and he tried to start a run with them directly.

Claude Managed Agents (beta) begins with CreateAgent, which is `client.beta.agents.create` in Python and TypeScript. `model`, `system`, `tools`, `mcp_servers` and `skills` are top-level fields of that body:

```json
{
  "name": "Hive helper",
  "model": "claude-opus-5-6",
  "system": "Help beekeepers plan inspections.",
  "tools": [{ "type": "agent_toolset_20260401" }]
}
```

A run is a session. CreateSession (`client.beta.sessions.create`) points at the agent through its required `agent` field and also needs the required `environment_id`:

```json
{ "agent": "agent_abc123", "environment_id": "env_abc123" }
```

Those five fields live on the agent, not on the session. The exception is the `agent_with_overrides` form of `agent`, which overrides them for one session. The SDK adds the `managed-agents-2026-04-01` beta header to both calls.